**Comment with Send to Claude unchecked, in Claude Docs**

In a shared Claude Docs doc, the Comment button with Send to Claude unchecked posts a question for the person who wrote the review. A collaborator such as the deal owner selects the relevant text, clicks Comment, clears the Send to Claude checkbox, and posts. This suits a situation the legal review didn't cover. The author must first share the doc, since nobody else can open it before then.